**Q: The numbers in my Claude newsletter are buried in paragraphs. Can I add graphs afterward, and should I say what kind?**

Yes to both. In a follow-up prompt, ask Claude to add Chart.js visualizations to the newsletter artifact (the interactive HTML digest), list the data you want charted, and specify the chart types: line charts for trends and bar charts for comparisons. Claude Academy gives this example:

```
Add Chart.js visualizations: customer sentiment (positive vs issues, 4-week trend), engineering velocity (features shipped per week), pipeline breakdown by stage with values. Use line charts for trends, bar charts for comparisons.
```

You can also ask for tables or other visual elements to make new data and trends immediately visible.